# Checklist for an Owner: shutting down a leaked "This is a beta tunnel" MCP tunnel

Use this list when a research preview MCP tunnel in claude.ai shows the banner "This is a beta tunnel" and any of its credentials has leaked. Such a tunnel has one remedy for every kind of leak, and it ends with the tunnel archived for good. An Owner (Owner or Primary Owner) performs items 1 to 3, in order.

**Cut off access**

1. **Keys.** Open the **Tunnels** page, find **Tunnels API**, select **Manage keys**, and revoke each Tunnels API key that is still active.
2. **Connectors.** Go to **Organization settings > Connectors** and remove each custom connector that points at the tunnel domain.
3. **Archive.** Archive the tunnel. This action is permanent.
4. **Notify.** Contact your Anthropic account team.

**Add a request if there was no banner**

These steps also apply to some tunnels whose page has no banner at all. If yours was one of them, ask the account team for access to MCP tunnels in item 4. You can't set up a new tunnel without that access.

**Finish the response**

Read the two cases below from the top and follow only the first that fits, if either does.

- A private key, a cluster, or a host could be exposed. Any one of the three qualifies as a case for the compromised MCP tunnel response, so carry that response out. It also handles an Owner's account that could be exposed.
- Only an Owner's account could be exposed. Secure the account, then check each tunnel.